The replayed-thinking count is the first number to check on every run of a Claude API preserved-thinking test. It tells how many earlier thinking blocks a request sends back for the API to compare with the conversation. A test slice, the set of captured conversations being replayed, scores perfectly when it never replays a block, and that score proves nothing. `drop_block_probe.py`, the replay script, issues a warning for any conversation whose maximum replayed-thinking count is zero.